**Can I trust the latest status event to tell me whether a Claude Managed Agents workflow run is actually working right now?**

Mostly, with two cases to handle. A workflow run is one execution of a program that the agent wrote to coordinate many agents, and in the Claude Managed Agents beta its state comes from four event types:

- `workflow_run.created`
- `workflow_run.status_running`
- `workflow_run.status_idle`
- `workflow_run.status_ended`

First case: you have `workflow_run.created` and no status event yet. That run hasn't started running, so show it as not started.

Second case: the session received a `user.interrupt`. A run that paused after the interrupt might still show as running, so a `workflow_run.status_running` event doesn't prove that work is happening at that point.